Once a quarter, Marek clicks through his company's Claude Enterprise settings and compares them with a checklist. Last time he found that a control had been loosened weeks earlier and nobody had noticed.

Bluebear Security automates that check through the Claude Compliance API, the interface that exposes Claude organization data to security platforms. It continuously compares a Claude Enterprise organization's security settings against a secure baseline, including SSO enforcement, trusted devices, permission bypass, network egress, data retention and connector auto-approval. When a control drifts, Bluebear opens an incident with remediation steps. It also ties Claude activity to what AI coding agents executed on developer machines.

To start, Marek needs the Primary Owner to turn on the Compliance API in Organization settings > API, since nobody else can. After an access key is created, the Bluebear Security setup guide covers the connection.